**Q: Zoom Client View, breakout room status 3. That means the rooms are closed, right?**

Not yet. For breakout rooms in the Zoom Meeting SDK Web Client View, 3 means Closing, and Closed is 4. The status arrives through the `onRoomStatusChange` event, which you register with `ZoomMtg.inMeetingServiceListener`. According to the Client View skill in the Zoom plugin for Claude (anthropics/knowledge-work-plugins), the codes are 2 for InProgress, 3 for Closing and 4 for Closed. These differ from the codes of `onMeetingStatus`, a separate event for the meeting connection, where 3 means disconnected.

```javascript
ZoomMtg.inMeetingServiceListener('onRoomStatusChange', (data) => {
  // status: 2=InProgress, 3=Closing, 4=Closed
  console.log('Breakout room status:', data);
});
```